Flashcards for a pharmacy-technician course come from two jobs: a live "explain this card" button and a bulk run that regenerates whole decks through batch processing. The developer wants declined questions rerouted to another model in both, using one shared helper.

Only the live button can use server-side fallback, the beta Messages API feature in which the Claude API reruns a refused request on another model. It is switched on with the `fallbacks` field and the `server-side-fallback-2026-07-01` beta. That field has three conflicts: a request carrying `fallbacks` can't also use batch processing, a fallback credit token, or the client-side fallback middleware, which has the SDK do the retrying.

The helper should add `fallbacks` to live Messages API calls only, leave it off batched requests, and drop it from any request that carries a fallback credit token or passes through the middleware.